Why would one bakery chain's storage never switch on? A production-planning software vendor sees that customer's `storage` feature at `inactive` and its status at `pending`, with no change from one check to the next.

For a platform offering Enterprise Frontier Safeguards (EFS), the thing to examine is timing. `storage` is one of the features that a customer's approval covers. If the vendor marked the chain as eligible at a point when it had only the zero data retention (ZDR) terms, that mark leaves `storage` set to `inactive`, and the status can stay `pending`. The vendor compares when it made the mark with which terms it held then.

If the timing doesn't explain it, the cause is something else and the question goes to the Anthropic account team. A vendor with no account team contacts the Anthropic sales team at https://claude.com/contact-sales.